# Symptom guide: leftover `type` enums after upgrading the Claude API PHP, Ruby or Java SDK

The SDK releases for API version `2026-10-21` remove the single-member enums of required fields that can hold only one value, mostly in beta Managed Agents classes. These symptoms point to code that still relies on them.

## PHP throws "Unknown named parameter"

A `with()` call still passes `type:`, which the factory no longer accepts for such classes.

```php
ManagedAgentsTextBlock::with(text: 'Hello Claude!');
```

Check positional calls as well: with `type` removed, every argument that followed it moves up one place.

## Ruby v2 code names a constant that no longer exists

References such as `Anthropic::Beta::Sessions::BetaManagedAgentsAgentMessageEvent::Type::AGENT_MESSAGE` or `Anthropic::Beta::Sessions::BetaManagedAgentsTextBlock::Type::TEXT` point at removed constants. Use the symbol:

```ruby
event.type == :"agent.message"
```

Optional fields keep their enums, so leave the `type` of `Anthropic::Beta::BetaManagedAgentsGlobToolConfigParams` as it is.

## Sorbet rejects `.new(type: "text")` in Ruby v2

The old `Type::OrSymbol` alias admitted a `String`. It was removed along with `Type::TaggedSymbol`, and the field is now a `Symbol`. Pass `:text` or omit the keyword. RBS signatures that mention a class's `type_` alias need updating too, since that alias is gone and the field is the literal, such as `:text`.

## Java v3 has no `type()` method on an event

Call `_type()`, which returns a `com.anthropic.core.JsonValue`, and compare it with a `JsonValue` instead of `BetaManagedAgentsAgentMessageEvent.Type.AGENT_MESSAGE`:

```java
if (message._type().equals(JsonValue.from("agent.message"))) {}
```

If the goal is to find out which variant a union holds, the union's `is*()` and `as*()` methods and its visitor still work exactly as before.